A crossword publisher compares clue-writing runs from week to week and records in a notebook which revision of the agent each run was supposed to use. The editor-developer would like the code that starts a run to state the revision itself.

Claude Managed Agents (beta) lets a session reference its agent in two ways in the Anthropic Java SDK. The short form, `.agent(agent.id())`, passes only the ID. The typed form, `BetaManagedAgentsAgentParams`, carries both the ID and the version:

```java
var session = client.beta().sessions().create(SessionCreateParams.builder()
    .agent(BetaManagedAgentsAgentParams.builder()
        .id(agent.id())
        .version(agent.version())
        .build())
    .environmentId(environment.id())
    .asyncTools(BetaManagedAgentsSessionAsyncToolsEnabledParams.builder().build())
    .build());
```

The agent must already exist before a session can use it. He saves `agent.id()` and `agent.version()` together at setup time and passes both whenever a run begins.